A grant-application checker logs a mix of 400 and 413 errors when it starts sessions with their opening events included. Some jobs attach many uploaded files, and others state several goals at once.

Claude Managed Agents defines these rejections for the `initial_events` array on session creation:

| Condition | Status |
|---|---|
| More than one `user.define_outcome` | 400 |
| A `user.define_outcome` that lacks a `rubric` | 400 |
| More than 100 file-sourced `document` content blocks | 400 |
| Request body larger than 32 MB | 413 |

The document limit is counted over the whole list, so spreading 120 files across several `user.message` events still fails. The checker should merge its goals into one `user.define_outcome` that has a `rubric`, send at most 100 file-sourced documents, and keep the body within 32 MB. When any event fails validation, no session is created.